**Q: If I set `multi_file_format=zip` when downloading a Code Artifact version from the Claude Compliance API, I always get a ZIP back, don't I?**

Not always. The setting applies to the version download endpoint:

```http
GET /v1/compliance/apps/code/artifacts/{artifact_id}/versions/{version_id}
```

With `multi_file_format=zip`, a version comes back as a ZIP archive of its files when two conditions hold. The version has to contain more than one file, and it must not be the version of a Claude Doc or a Claude Sheet. Those two exceptions are identified by the Artifact's `artifact_type`: `claude_docs` for a Claude Doc and `claude_sheets` for a Claude Sheet. The endpoint streams its response body in chunks with no `Content-Length`.